**Q: ZDR customer, `programs.efs.status` is `rejected`. Full checklist?**

Three actions apply to an end customer your platform marked for zero data retention (ZDR) on Claude Platform:

1. Stop ZDR. Move their requests for models under your ZDR terms to 30-day retention.
2. Remove their mark, the eligibility mark that ZDR shares with Enterprise Frontier Safeguards (EFS).
3. Treat them as a customer without EFS. Their requests carry the ID of their unmarked user profile and go through the workspace without EFS, never the one with EFS on.

Before step 3, check Access Transparency. If it's on for the workspace without EFS or your whole organization, Anthropic can refuse those requests, so ask your Anthropic account team how to serve the customer before sending them.